Two Claude Tag Bundles can disagree about the same GitHub repository. One allows only reading of `acme/docs`, and another has it on its write access list. In a Slack channel where the second Bundle grants that write access, Claude is able to write to `acme/docs` regardless of the first. The restriction belongs to the Bundle that sets it, in its `read_only_repositories` list in the Claude Tag API (beta, Claude Enterprise organizations only).